Long sessions are normal for a genealogy research companion on Claude Opus 5.5. Once a chat grows large, home-made code replaces the oldest turns with a paragraph of notes and resends the last six turns untouched, reasoning included.

Those six turns are where the trouble lies. Claude Opus 5.5 has preserved thinking, and each thinking block is checked against its prefix: `system`, `tools`, and every earlier message. Trimming, collapsing, or summarizing older turns changes the prefix of the thinking in the kept turns, so the prefix check fails. On Claude Opus 5.5 that might or might not return a 400 error.

Claude Platform offers two ways out for code that shortens older turns while keeping the latest ones unchanged. The developer can let the API write the summary, or keep the home-made summary and remove the thinking from the kept turns.